Memory for the anthropics/commerce-agents merchant agent on the Claude Agent SDK is in-memory by default: the `MemoryStore` lives inside the toolset handed back by `make_options`, next to the session's provenance state and the approval marks. To use durable memory, the host skips that default toolset, passes its own store as `memory_store`, and builds the options the same way `agent.py` in `merchant_agent_sdk` does. The class it constructs for this is `MerchantToolset`, called as `MerchantToolset(memory_store=...)`.